**Q: I'm trying to explain to my executives why developer productivity is a leadership topic. How did Money Forward's CTO frame it when talking about Claude Code?**

Tran Ba Vinh Son, Money Forward's Group Company CTO and Manager of MEPAR (Money Forward Engineering Productivity AI Research), tied it to competition. In Anthropic's case study, Son said: "Speed is our core value and moat. Developer productivity is therefore a business strategy: the faster we turn ideas into reliable products, the stronger our competitive position." Son credited Claude Code with compressing cycle times, elevating code quality and letting small teams ship bigger features with confidence. The stated vision was "an AI-assisted development model where Claude is an integral teammate across planning, implementation, testing, and operations."